Contacting someone twice with the same opener is a visible and avoidable mistake, which is why a record is kept even without a customer relationship management (CRM) system, in a lightweight spreadsheet the next run can check. Logging covers each sent or drafted touch with its recipient, timing and position in the sequence. Activity is tied to the correct contact and deal, open rows receive a next step with a date, and prospects who have gone quiet are raised for the following pass. This is `crm-autopilot` in log mode, the fourth step of grow-pipeline in Anthropic's Small Business plugin.